An engineer who is Project Owner on the Google Cloud project meets the project role requirement for an Enterprise Frontier Safeguards (beta) bucket on Google Cloud Storage, but ownership alone doesn't let that engineer change an organization policy. The role for policy changes is held on the Google Cloud organization and isn't bundled into Project Owner. If setting up the customer-owned bucket, which holds a workspace's Sealed Safety Data, calls for a policy change, the role to have is `roles/orgpolicy.policyAdmin`.